The web search tool on Claude Platform connects Claude to real-time web content. A model's training ends at a knowledge cutoff, and this tool lets Claude reach past that date and answer with up-to-date information. Responses that rely on a search carry citations, and those citations point to sources taken from the search results. The feature's status is stable.